10 June 2026 is the date Anthropic set for its developer event in Tokyo. It falls after the other two dates announced for the same series, May 6 in San Francisco and 19 May in London. The June event, planned as a single day of workshops, demos and conversations with Claude's teams, carries the name Code with Claude Tokyo.